Findings from an eval health audit are best delivered as observations and suggestions. The checks applied to a Claude API eval are declarative, but the report to the human takes a different tone. An eval's author almost always has context that justifies choices an outsider would flag, so an unusual decision noticed during the audit is not necessarily a bug.